A listener in the email-agent demo (Anthropic's claude-agent-sdk-demos repository, TypeScript) that requests a structured answer without choosing a model gets `claude-3-5-haiku-20241022`, since the default is `haiku`. Asking for `sonnet` selects `claude-sonnet-4-20250514`, and `opus` selects `claude-opus-4-20250514`. These are hard-coded IDs of older Claude models dated 2024 and 2025, the ones the demo's listener design targeted. The choice is made through the `model` field in the options of `context.callAgent`:

```typescript
model?: "opus" | "sonnet" | "haiku";
```